**Tokens the user never typed**

Someone chatting with Claude may fill the context window, the model's size-limited working space, while having written far less than it holds. Part of the explanation is that a good deal of content is placed in the window ahead of the first message. That content can also influence what Claude says, and each Claude product adds something different. The name for it is prepended context.